A school secretary receives a long enrollment packet. She wants to find a certain clause, see which blanks are still empty, and drop two unneeded pages before she saves a copy.

The interactive viewer in PDF Tools, a Claude marketplace plugin for Claude Desktop and other local MCP hosts, has a feature for each step. For reading, it offers page navigation, zoom, search, text selection and fullscreen, so she can search for the clause and zoom in on it. Form fields appear in a sidebar with their fill status, which shows her which ones are complete and which are not. Visual page management lets her reorder, rotate and remove pages before saving, so the two extra pages can be taken out and any sideways page turned upright while she is looking at the document.